An IT manager at a growing design agency wants staff to get into Claude Desktop with the company login they already use for everything else, with nobody in the organization able to skip it. Single sign-on (SSO) fits: organizations on the Team and Enterprise plans can require SSO for all users.

Setup instructions depend on the protocol that her identity system speaks. SAML configuration is described in the support article "Setting up SSO" at https://support.claude.com/en/articles/13132885-setting-up-single-sign-on-sso. OIDC setup is in the Claude Enterprise Administrator Guide at https://claude.com/resources/tutorials/claude-enterprise-administrator-guide.

Because the agency filters outbound traffic, she also tells her network colleague that SSO relies on some third-party hosts, which are listed in Claude Code's network configuration documentation.